Requests from the Anthropic Terraform provider are signed with AWS credentials on two platforms: Claude Managed Agents on Amazon Bedrock and Claude Platform on AWS, selected with `platform = "bedrock"` and `platform = "aws"`. The credentials can come from either of two places. One is the default AWS credential provider chain. The other is a specific profile, which you name in the provider block's `aws_profile` argument.